One test of Tomasz's code-review plugin for Claude Code keeps scoring low, and the number alone tells him nothing. He has been rerunning the prompt by hand and guessing at the cause.

The explanation is already in `report.html`, the HTML report that `claude plugin eval` writes (Claude Code v2.1.269 or later). Inside each case, the with-plugin runs come first and the baseline runs, made without the plugin, come after. Every run lists its graders, the pass/fail checks on what Claude produced, and each grader has a pass or fail chip.

Tomasz should read the failed graders of the low run. They are already expanded, with their explanation visible. For an `llm` grader, where a judge model makes the call, the report also shows the judge's votes and the evidence that the judge was shown.